A document-drafting product built on the Claude API gives each business customer a user profile, the record that identifies that customer's traffic to Anthropic. The developer has been told by Anthropic that end customers can apply for zero data retention (ZDR) themselves, and is now looking for the form to send them to.

The entry point is the Verification Portal enrollment link, the link a developer creates for a user profile. Where Anthropic has told a developer that this route applies, end customers apply for ZDR from that link.

ZDR does not simply follow the rules of other programs reached through the portal, such as the Cyber Verification Program. It comes with separate conditions and a status field of its own. Before giving ZDR to a customer who applied, the developer checks that the customer's data retention exemption is `active`.